**Lab exercise: finish the reminder loop (Claude Python SDK, beta)**

Goal: make a `claude-opus-5-6` agent report in after five silent tool-calling steps, using progress updates (`thinking` blocks with text) and a turn-scoped system message, an instruction valid until the next user message. You supply `tools`, `messages`, and code that runs each `tool_use` block and adds its `tool_result` block to `results`.

```python
client = anthropic.Anthropic()
REMINDER = (
    "The user hasn't heard from you in a while: "
    "say in a few words what you're doing, then continue."
)
QUIET_LIMIT = 5
MAX_REMINDERS = 3
quiet_steps = reminders = 0

while True:
    response = client.beta.messages.create(
        model="claude-opus-5-6",
        max_tokens=16000,
        betas=[
            "thinking-display-updates-2026-08-18",
            "mid-conversation-system-clear-at-2026-08-21",
        ],
        tools=tools,
        messages=messages,
        thinking={"type": "adaptive", "display": "updates"},
    )
    messages.append({"role": "assistant", "content": response.content})

    spoke = False
    results = []
    for block in response.content:
        match block.type:
            case "text" if block.text:
                spoke = True
            case "thinking" if block.thinking:
                spoke = True
            case "tool_use":
                ...  # run the tool, append a tool_result to results
    if response.stop_reason != "tool_use":
        break
    messages.append({"role": "user", "content": results})

    if spoke:
        quiet_steps = reminders = 0
    else:
        quiet_steps += 1
    if quiet_steps >= QUIET_LIMIT and reminders < MAX_REMINDERS:
        messages.append({"role": "system", "content": REMINDER,
                         "clear_at": "next_user_message"})
        quiet_steps = 0
        reminders += 1
```

Check your version against four points. The assistant content is stored first, and any `stop_reason` other than `"tool_use"` ends the loop. The tool results go in as a user message, with the reminder behind them. Only non-empty text counts as speaking, whether it comes in a `text` or a `thinking` block, and speaking zeroes both counters. Sending a reminder restarts the quiet count and uses up one of the three allowed. Extend the two `spoke = True` branches to print the text so that the user sees it.